A campus shuttle tracker answers "where is my bus?" using `claude-haiku-4-5-20251001`. Every sample that its student developer has seen for automatic tool execution names an Opus model, so she suspects that she would have to switch.

She can keep her model. The tool runner, the beta SDK feature that executes tools and handles the request/response cycle for Claude, supports three families beyond Opus and Sonnet:

- Haiku: `claude-haiku-5-5` and `claude-haiku-4-5-20251001`
- Fable: `claude-fable-5-2`, `claude-fable-5-1`, and `claude-fable-5`
- Mythos: `claude-mythos-5-2`, `claude-mythos-5-1`, `claude-mythos-5`, and `claude-mythos-preview`

In the Python SDK, with `find_bus` defined through the `@beta_tool` decorator, she passes the Haiku ID as `model`:

```python
runner = client.beta.messages.tool_runner(
    model="claude-haiku-4-5-20251001",
    max_tokens=1024,
    tools=[find_bus],
    messages=[{"role": "user", "content": "Where is the north loop bus?"}],
)
```